**Webhook-started sessions on Daytona**

The anthropics/claude-quickstarts repository includes a demo, in `managed-agents/self-hosted-sandboxes/daytona/`, that runs managed-agent sessions in Daytona sandboxes. Each session gets a sandbox of its own, and a webhook sets the process in motion. A Daytona sandbox is a full Linux container, so the default toolset of `bash`, `read`, `write`, `edit`, `glob` and `grep` works there unchanged.

A self-hosted environment is a work queue rather than a sandbox template, so something on the operator's side has to take work from it. In this demo that job belongs to `daytona_webhook.py`, a FastAPI app. When Anthropic sends the `session.status_run_started` webhook, the app verifies it with `client.beta.webhooks.unwrap()` and then empties the queue with the SDK poller:

```python
client.beta.environments.work.poller(drain=True, auto_stop=False)
```

For every session it claims, the app creates a Daytona sandbox, uploads the script `sandbox_runner.py` and starts that script.

The webhook serves only as a wake-up signal. A delivery does not start just one session; it drains everything waiting in the queue. If earlier deliveries were missed, the next one to arrive picks up the work they would have started.

This arrangement also determines who can cause spending. The demo's README describes the environment as the unit of trust and warns that anyone able to create a session in the workspace with that `environment_id` gets a sandbox, charged to the operator's Daytona bill.